Before a school librarian adds a web search tool to Claude, she wants to know who built it and whether anyone has confirmed that the builder is who they claim to be.

For the Oxylabs Web API plugin, the Claude marketplace listing answers both questions. It shows the plugin as made by Oxylabs, and it gives the developer tier as "Verified". The marketplace explains the label this way: "Verified plugins come from developers whose identity Anthropic has verified." The statement concerns the developer's identity, which is what the librarian asked about. She can find the tier on the listing at claude.com/marketplace/plugins/oxylabs-web-api, next to the "Made by Oxylabs" line, along with a "Learn more" link. The plugin itself provides live web search, page reading and company lookup.